**Q: Any gotchas when the rebalance review queries Addepar for drift?**

Two query settings matter, according to the portfolio-rebalance-review skill in Anthropic's Claude for Financial Advisors plugin.

The first is lookthrough, which decomposes a fund into its underlying constituents. The skill says to turn it off for drift purposes. Lookthrough is a separate risk-review lens: an IPS, the document holding the client's allocation targets, names sleeves at the fund-commitment level, and lookthrough silently returns an incompatible set of buckets with no warning.

The second is grouping. Claude is told to group by `direct_owner`, not `account`, because `account` is not a valid grouping key in Addepar and produces an error.